A property-listing site generates apartment descriptions through Amazon Bedrock. Its developer wants to move to Claude Opus 5.6 and is about to paste in `claude-opus-5-6`, copied from a colleague's project that calls the Claude API directly.

Amazon Bedrock names the model differently. The Claude Opus 5.6 ID there is:

```text
global.anthropic.claude-opus-5-6
```

This ID belongs to the `bedrock-runtime` endpoint, which is the one that serves the `InvokeModel` and `Converse` APIs. If the listing site uses either of those two APIs, this is the ID listed for it. The `global` prefix at the front lets AWS route the requests worldwide.

Amazon Bedrock should not be confused with Claude Platform on AWS, a separate platform where the Claude Opus 5.6 ID is the shorter `claude-opus-5-6`.